Someone who wants a Claude API session to delegate substantive tasks to parallel subagents by default will not find a flag to set. The behavior comes from combining features that already exist: a documented effort level (Anthropic's example picks `xhigh`), system messages sent partway through the conversation to say delegation is now expected, and wording in a tool's description that gives ongoing permission to fan out. Those system messages need a model and platform that support them. Put together by the developer, these pieces form what is called an orchestration mode.